Re-upgrading a Docker Compose deployment of self-hosted Claude Managed Agents, after a rollback to 0.16.x or earlier, sorts session volumes into two groups. Volumes that belong to sessions that were archived, deleted, or lost in a database restore are deleted, which is why you copy them before you start. Every remaining session gets its files back in `/workspace`, in the state that they had before the rollback.